**Uncertain means refuted**

Doubt counts against a finding in Anthropic's Python orchestration mode example for the Claude API. Once the initial parallel subagents have all finished, each result goes to another agent whose task is to disprove it. That agent does not trust the reported claims: it re-derives them from the underlying material using bash, and it is told to default to refuted if unsure. No separate loop is written for this, because the checkers run through the same subagent path. The example calls this round the verification wave.